Publishers, curricula and research datasets stand behind the student errors and instructional guidance that the Learning Commons Knowledge Graph returns, and none of them may be named in either output file or in any chat message. Claude is given this instruction by the k12-check-for-understanding skill from the anthropics/k12-teacher-skills repository, where it rests on the data-use guardrail in the skill's SKILL.md.